Yuki wrote a subagent months ago that starts long test runs in the background and later collects what they printed. After a Claude Code update, she reviews its tool list and doubts that the entry for fetching those results still means anything.

The entry is `TaskOutput`, which previously retrieved output from a background task and was removed in Claude Code v2.1.277. Claude now gets the same information another way: it reads the background task's output file with the `Read` tool, the built-in tool that reads the contents of files. On v2.1.277 or later, Yuki should drop `TaskOutput` from the subagent's tool list and make sure that `Read` is in it. Any permission rule or hook matcher that names the removed tool needs the same cleanup.